The Cobrief plugin, which the Claude marketplace lists for searching European procurement data and managing a tender pipeline, includes a connector. The connector has the same name as the plugin, Cobrief, and it connects to mcp.cobrief.com. It is the item shown under the heading "What's included" on the plugin's marketplace page.